**Review Briefing: Points to Check in a Zoom Recording Pipeline**

This briefing is for reviewers of code modeled on the Recording Download Pipeline guide in the partner-built Zoom plugin (anthropics/knowledge-work-plugins), which copies Zoom cloud recordings to external storage and can then remove them from Zoom.

**Missing recordings.** The guide classes an HTTP 404 as a permanent error that should not be retried. Its `downloadWithRetry` function, built on `async-retry`, ends the loop with `bail` and returns.

**Unauthorized responses.** An HTTP 401 leads to a token refresh, after which the error is thrown again so the download is repeated. Any other non-404 error is also rethrown.

```javascript
if (error.response?.status === 404) {
  bail(new Error('Recording not found'));
  return;
}
if (error.response?.status === 401) {
  await refreshAccessToken();
}
throw error;
```

**The removal request.** Recordings are removed only after a successful upload, with a DELETE to `https://api.zoom.us/v2/meetings/{encodedUuid}/recordings` that carries an `Authorization` header of the form `Bearer ${accessToken}`.

**UUIDs with slashes.** A meeting UUID containing `/` or `//` should be double-encoded, according to the guide, before it enters that URL:

```javascript
const encodedUuid = encodeURIComponent(encodeURIComponent(meetingUuid));
```

**Archive records.** The guide's `markAsArchived(meetingUuid, s3Path)` performs an upsert on `db.recordings` with four fields. Check that `meeting_uuid` and `s3_path` hold the meeting's UUID and the storage location, that `archived_at` is set to the current date with `new Date()`, and that `deleted_from_zoom` starts as `false`.